Gunjan Patel, Director of Engineering at Palo Alto Networks, said in the company's Claude case study that "Anthropic prioritized safety and security a lot more than other LLMs." He added that Anthropic discusses security and safety implications in every meeting, and he called that a big deal for the largest cybersecurity company. His remarks appear among the reasons his team chose Claude on Google Cloud.